**The user query embedding (RAG step 4)**

The user query embedding is the numerical vector that represents a user's question. Step 4 of the RAG (Retrieval-Augmented Generation) flow in the Claude Academy course "Claude with Amazon Bedrock" produces it with `generate_embedding`, the Python function that also embedded the document chunks. The result has the same embedding format as the stored chunks and can be compared against them.

```python
user_embedding = generate_embedding("What did the software engineering dept do last year?")
```